`agent_with_overrides` lets a Claude Managed Agents session clear an agent's fields with `null` or `[]`, and it rejects three such attempts with a 400.

- `model: null` always fails, with the error `agent_model_required`.
- Clearing `tools` fails when the session's effective `skills` is non-empty, because skills require the `read` tool.
- Clearing `mcp_servers` fails when the effective `tools` still contains an `mcp_toolset` that references one of the agent's servers.

"Effective" means the value that the session would run with, whether inherited or overridden.